Shopify Sales & CRO Skills - Automations.app is a plugin listed in the Claude marketplace. Given the URL of a Shopify store, it audits the store to find where shoppers drop off and to identify what should be fixed first. The letters CRO in its name stand for conversion rate optimization. Its marketplace listing at claude.com offers an "Add to Claude" link.